A warehouse robot controller handles one command per turn, yet Claude sometimes returns three tool calls at once. The developer looks for an off switch and plans to put it beside `model` and `max_tokens`.

Those multiple calls come from parallel tool use, which the Claude API enables by default. The switch is `disable_parallel_tool_use`, but it isn't a top-level request parameter. It belongs inside the `tool_choice` object, as in this Python SDK argument:

```python
tool_choice={"type": "auto", "disable_parallel_tool_use": True}
```

What the flag does depends on the `type` next to it. With `auto`, Claude calls at most one tool per response. With `any` or `tool`, Claude calls exactly one, and models without forced tool use return a 400 error for those two types.